An organization owner goes to the Users page to clear a colleague's usage limits and finds the **Reset usage limits** action unavailable. She also cannot create a seat tier of her own. In Claude for Government, both symptoms can come from one setting being off: **Let organizations manage their own seat tiers**, found on the admin portal's **Config** page.

The setting is on by default. While on, it lets organization owners create and edit self-managed seat tiers on the Tiers page, in addition to the Anthropic-managed ones. When it is off, the **Reset usage limits** action on the Users page is also unavailable. She cannot switch it back herself, because it is read-only for organization owners. Only tenant administrators can change it, so she asks one of them to turn it on.